In Anthropic's `k12-lesson-plan-creation` skill, curriculum and subject map one to one: Illustrative Mathematics goes with math and OpenSciEd goes with science. Each subject reference file carries its curriculum's structures and language inline. When a teacher uses a curriculum that the subject file doesn't cover, the skill tells Claude to follow that file's "no curriculum named" path and not to fake curriculum-specific terminology.